Ingrid administers Claude for a manufacturer that has rolled out Claude for Intune. She keeps emailing staff to ask them to use that app instead of the ordinary phone apps, with little effect.

The organization's "Mobile app restriction" setting does this without emails. It has three options:

- "No restriction" blocks none of the mobile apps.
- "Block unmanaged apps" blocks Claude's mobile apps other than Claude for Intune, such as Claude for iOS and Claude for Android.
- "Block all mobile apps" blocks those apps and Claude for Intune too.

Ingrid wants "Block unmanaged apps"; "Block all mobile apps" would shut out the app she deployed. The Compliance API feed (`GET /v1/compliance/activities`) reports this setting in `ClaudeOrganizationSettingsUpdated` activities through two update types: `public_mobile_apps_enabled`, false under either blocking option, and `managed_mobile_apps_enabled`, false only under "Block all mobile apps".